**Decision guide: choosing a Claude model and effort level**

The newest models in Anthropic's cost measurements, ordered from lowest to highest cost and capability, are Claude Haiku 5.5, Claude Sonnet 5.5, Claude Opus 5.5 and Claude Fable 5.2, the frontier model. On Claude Platform you pick the model, the effort level and the architecture per request. Find the case that matches yours.

**You run large volumes and can check the outputs.** Start with Claude Haiku 5.5.

**You are comparing two models.** Measure what each costs per completed task. The per-token price is the wrong basis for the comparison.

**A newer version of your model exists.** Run it on your own tasks before switching, because an upgrade can push cost per task up or down. Most upgrades in Anthropic's coding tests were cheaper per solved task.

**Quality is fine and the bill is too high.** Keep the model and try a lower effort setting.

**Quality falls short.** If you had lowered effort, put it back. If you had not, move one tier up, for example from Claude Sonnet 5.5 to Claude Opus 5.5, and use that model's default effort.

**A lower-cost model stalls only on hard decisions.** Try the advisor strategy, in which a second model is available to consult. It can help only on the occasions when your model actually consults it. Before committing, price the advisor's model alone at low effort and measure the consult rate.

**The job is bigger than one context window.** Use the orchestrator strategy: divide the work and give the parts to lower-cost models.

The measured results behind this guide are Anthropic-internal and directional, so confirm them on your own workload.